**Are sampling parameters off limits now?**

*Read somewhere that Anthropic says to stop sending `temperature` to Claude Sonnet 4.6. Is that a blanket rule? My internal test harness sets it and doesn't care about watermarks.*

The watermark guidance isn't a blanket rule. It has a condition: omit `temperature`, `top_p`, and `top_k` if you need your output to carry Anthropic's text watermark, the marking on text that supported Claude models generate. A harness with no such need falls outside that instruction.

Just know the trade-off. With a non-default value for any of those sampling parameters, the output might not be watermarked. This conditional guidance covers Claude API requests to Claude Opus 4.6, Claude Sonnet 4.6, Claude Opus 4.5, Claude Sonnet 4.5, Claude Haiku 4.5, and Claude Opus 3 (model access on request).